To see which model an agent uses in the example Managed Agents thread on Amazon Bedrock (beta, Claude API), look for the model ID `"us.anthropic.claude-sonnet-5-5"`. Next to that `id` sit an `effort` value of `{"type": "low"}`, a `speed` value of `"standard"` and an `inference_geo` field. Get Session Thread (Amazon Bedrock) places these four fields in the `model` object nested inside `agent`, that is, `agent.model`.